**Five kinds of evidence for a plugin suggestion**

Claude Code can tie a marketplace plugin suggestion to where the session is running, which shell commands Claude ran, which hostnames appeared in Bash command URLs, which files Claude read, or which dependencies a package manifest declares. In `marketplace.json` these correspond to `cwd`, `cli`, `hosts`, `filesRead` and `manifestDeps`. An operator needs to fill in one or more of them, because a plugin with none set is never suggested. All five belong to the object named `signals`, nested in the plugin's `relevance` block.